Many applications built with Claude resend the same system prompt, or the same reference documents, with each request they make. That repetition is an opportunity to spend less money and less time. The technique that delivers the savings is prompt caching: the system prompt or documents common to every request are cached. A support app that includes one product manual in all its requests is a typical case.